**Is one-second memory sync possible on a self-hosted worker?**

It is not: 5 seconds is the minimum for self-hosted Claude Managed Agents (beta) workers. An operator who finds the default of 15 seconds too slow can pick a value down to that floor, accepting more requests to the memory store in exchange for less time spent on outdated files. The setting to change is the `EnvironmentWorker` sync interval, called `memory_sync_interval` in Python (seconds), `memorySyncIntervalMs` in TypeScript (milliseconds) and `MemorySyncInterval` in Go (a duration).